**What `batch_tool` changes in Claude's behavior**

`batch_tool`, a developer-defined tool that takes a list of other tool calls, makes Claude much more likely to group related operations together. That result comes from the Claude Academy course "Claude with Google Cloud's Vertex AI", which states it without naming a model version. In the course's example, a user asks for two reminders. Claude replies with one `batch_tool` call containing both `set_reminder` invocations, "Dr appt" and "Taxes due", instead of making a separate request for each reminder.